An older project at a kayak-tour operator is pinned to `claude-sonnet-4-6`, and its developer wonders whether moving to an agent that works on GitHub repositories forces a model change.

It does not. GitHub access in Claude Managed Agents (beta) lists `claude-sonnet-4-6` as supported, so that ID can go in the `model` argument of Python's `client.beta.agents.create`. The supported models, by family, are:

- Sonnet: `claude-sonnet-5-6`, `claude-sonnet-5-5`, `claude-sonnet-5`, `claude-sonnet-4-6`
- Haiku: `claude-haiku-5-5`, `claude-haiku-4-5-20251001`
- Opus: `claude-opus-5-6`, `claude-opus-5-5`, `claude-opus-5`, `claude-opus-4-8`, `claude-opus-4-7`, `claude-opus-4-6`, `claude-opus-4-5-20251101`
- Fable: `claude-fable-5-2`, `claude-fable-5-1`, `claude-fable-5`
- Mythos: `claude-mythos-5-2`, `claude-mythos-5-1`, `claude-mythos-5`, `claude-mythos-preview`

Two entries carry date suffixes, `claude-haiku-4-5-20251001` and `claude-opus-4-5-20251101`. The oldest Sonnet version on the list is 4.6, the one this project already uses.